**Q: Suppose our sponsor's safety assessment committee sees something worrying. Does it have any say in changing how the study is run?**

A: It can take part in that decision. The FDA Draft Guidance "Safety Assessment for IND Safety Reporting" (IND stands for Investigational New Drug) says the committee can also participate in decisions about whether the conduct of the study should be revised, for example by changing eligibility criteria or revising informed consent. It may do so together with other parties, such as steering committees or data monitoring committees (DMCs). This wording from the FDA draft is quoted in the clinical trial protocol template bundled with the clinical-trial-protocol skill in Anthropic's anthropics/healthcare repository.